The `verifier` sub-agent is an addition that participants try in the customer-support breakout of Anthropic's agent-sdk-workshop repository. It is the final item on the breakout's validation checklist, after the runs of tickets T-1047 and T-1050. The checklist poses it as an open question rather than a guaranteed result: once the `verifier` is added alongside the main support agent, does it catch anything the main agent missed?